`period` is an optional body parameter of Approve Spend Limit Increase Request, a beta organization endpoint of the Claude API. It selects the window over which the newly written per-user spend limit resets, and it accepts `"daily"`, `"weekly"` or `"monthly"`. When `period` is not supplied, it defaults to the period the member was blocked on. This body sets a monthly limit explicitly:

```json
{
  "amount": "50000",
  "period": "monthly"
}
```